A platform engineer, Ravi, wants Claude Code to follow the shared library's written conventions whenever someone edits that library from another package. He exported an environment variable he had heard about, kept `../shared` in the `additionalDirectories` setting, and saw no change.

The variable is `CLAUDE_CODE_ADDITIONAL_DIRECTORIES_CLAUDE_MD`. It makes Claude Code load CLAUDE.md and `.claude/rules/` files from a directory added with the `--add-dir` flag or the `/add-dir` command. Despite the similar name, it has no effect on directories listed in the `additionalDirectories` setting, which explains Ravi's result.

The working combination pairs the variable, set to `1`, with the flag:

```bash
CLAUDE_CODE_ADDITIONAL_DIRECTORIES_CLAUDE_MD=1 claude --add-dir ../shared
```

Launched like this, Claude can read and edit the shared directory and has its CLAUDE.md and rules files loaded. With the variable set, a directory added through `/add-dir` gets the same treatment.